A bare `{type: agent_toolset_20260401}` in a Claude Managed Agents config enables every tool in the prebuilt toolset. That means all eight, with `web_fetch` and `web_search` among them. Switching the two web tools off takes an explicit entry for each in the toolset's `configs` list:

```yaml
type: agent_toolset_20260401
configs: [{name: web_fetch, enabled: false}, {name: web_search, enabled: false}]
```

Listing both by name is the recommended practice, in place of relying on the API default.